All month, a dog groomer has photographed her receipts and attached them to expenses in her accounting software. At close she wonders whether she must gather them again. She does not need to for those expenses. In Step 5, the receipts check, the month-end-prep skill in Anthropic's Small Business plugin tells Claude to check the ledger first, because an attachment on a transaction counts as a receipt on file.

The field that signals an attachment depends on the ledger:

- QuickBooks uses `AttachmentCount`.
- Xero uses `has_attachments`, which is returned only with `include_line_items=true`.
- Zoho Books uses `has_attachment` on invoices and expenses.

If the groomer keeps her books in Xero, the request has to carry `include_line_items=true`, or the attachment field does not come back.